A repository attached to a Claude Managed Agents deployment can be checked out at a named branch or at a specific commit. The Anthropic Terraform provider's `anthropic_beta_deployments` data source reports each case in its own nested block. A branch shows up as `branch`, whose `name` string is the branch name. A commit shows up as `commit`, whose `sha` string is the full commit SHA. The two blocks are the forms of `items.resources.github_repository.checkout`.